**Reading Anthropic's access records is fine, but how do I check the records themselves rather than just trusting the feed?**

Use the transparency log. It's the mechanism for verifying Access Transparency events, the `anthropic_access` entries in your Compliance API Activity Feed that each record someone at Anthropic viewing your data.

It helps to keep three tools apart. The Activity Feed is where you read the events. The reason codes explain why a given access happened. The transparency log is where you verify the events themselves. Since your question is about confirming a record and not about interpreting it, the log is the one you want.